The single-edit floor in a generated-artifact eval is the spread that one prompt change has to clear before it can be distinguished from build noise. It applies when hill-climbing a Claude-powered app whose tuned prompt stochastically builds the thing being scored, such as a memory store. Measure it before round 1: keep the prompt unchanged, rebuild the baseline artifact two or three times, and score every build in the same way. The spread across those no-change rebuilds is the floor.